Laptops at a construction site lose their connection several times an hour, and the materials-estimating client saves a "last event seen" marker to disk to work out where to resume.

Claude Managed Agents' TypeScript reference custom tool loop (`@anthropic-ai/sdk` 1.19.0 or later, beta namespace) needs no marker. Each connect follows this order:

```typescript
stream = await sessions.events.stream(session.id);
if ((await sessions.retrieve(session.id)).status === "terminated") break;
seen.clear();
calls.clear();
states.clear();
done = false;
for await (const event of sessions.events.list(session.id)) track(event);
```

`sessions` is the beta sessions client, and `track` updates the loop's state (`seen`, `calls`, `states`, `done`) from one event. The stream opens before history is listed, so no event falls between the two. A terminated session stops the loop. Otherwise the state is wiped and rebuilt from the whole history, independent of what earlier streams delivered. If the last turn in that history is over, the loop ends at once.